**Reading the stderr lines of a first gateway boot**

Seeing `claude gateway listening on http://0.0.0.0:8080` means the start reached its last expected line. Working backward on a new database, a startup banner precedes it, numbered lines such as `migration 1 applied` come earlier, `waiting for migration lock` comes before those, and the `config.load` event opens the log. A lock message that doesn't clear may point to a second replica running migrations, so look up key 6775156 in PostgreSQL's `pg_locks`. This ordering marks a successful boot of Claude Code's Claude apps gateway.